# Time buckets in the Claude API token usage report

The Claude API's Get Token Usage By Dimension endpoint, `GET /v1/organizations/analytics/usage`, reports an organization's token usage over a date range. It is in beta, needs an API key with the `read:analytics` scope or an Admin API key, and returns a 400 error to organizations with HIPAA readiness enabled. The optional `time_bucket_width` query parameter decides whether the report is a time series or a set of totals.

**With buckets.** A time bucket is a fixed slice of the range, and its width is `1d`, `1h` or `1m`. The response holds one row for each pairing of bucket and `group_by[]` dimension combination that has usage. Each row's `starting_at` and `ending_at` are the bounds of its bucket. Setting a width makes the `ending_at` query parameter mandatory, and the time bucket counts toward the page size set by `limit`.

The `1m` width has a tight ceiling: the range may cover 24 hours at most. That drops to 6 hours when `group_by[]` contains `claude_project_id` or a tag.

**Without buckets.** When `time_bucket_width` is left out, every row aggregates the requested range, and both `starting_at` and `ending_at` are rounded down to the hour. A request for 09:20 to 17:40 therefore covers 09:00 to 17:00.

**Chronological order.** Bucketed rows can be sorted with `order_by=time`. Buckets follow the `order` direction, newest first by default, and rows inside one bucket are ranked by `total_tokens`, highest first. The value only works alongside `time_bucket_width`; in an unbucketed request, `time` is the same as `total_tokens`.

```
GET /v1/organizations/analytics/usage?starting_at=2026-03-02T00:00:00Z&ending_at=2026-03-03T00:00:00Z&time_bucket_width=1h&group_by[]=model&order_by=time&order=asc
```

This request lists hours from oldest to newest, with the heaviest model first within each hour.